Commands that Claude Code runs through its Bash tool can read the identifier of the session they belong to. Hooks are passed this identifier as `session_id`, and release 2.1.132 made a matching value available in the Bash tool's subprocess environment. A command gets it from the environment variable named `CLAUDE_CODE_SESSION_ID`.